**My retry wrapper resends on failure, but the preserved-thinking 400 just comes back. How should code handle it?**

Don't resend the refused body. The 400 means the conversation before a replayed thinking block was edited, and an identical request carries the same edit. Retry once, this time with the `thinking-binding-controls-2026-08-01` beta header and `prefix_mismatch_behavior: "drop_block"` under `thinking.block_binding`, so the Claude API drops the invalid thinking and accepts the request.

Then persist that choice with the session. Every later request in the session has to send it too, including after a process restart, because a stale block fails the check again each time it is replayed. Repairing a broken session one request at a time is the pattern to avoid.